A team with no written escalation matrix can come away from setup with one. After answering the escalation questions, such a user is offered the same content formatted as a standalone matrix, ready to be circulated, posted on the wiki or given to a newcomer. A user who uploads a matrix takes a shorter path: the questions are skipped, and Claude pulls the approval rules from the document and checks only the ambiguous points. Both paths are instructions in Part 3 of the cold-start-interview skill, which belongs to the commercial-legal plugin in Anthropic's claude-for-legal repository.